**Briefing: running Anthropic Sandbox Runtime on Linux**

Anthropic Sandbox Runtime (`srt`) uses `bubblewrap` for OS-level sandboxing on Linux and filters network access through proxies. Its README describes the Linux filesystem and network isolation as strong and records the limits below.

*Routing.* Traffic is currently directed to the proxies by three environment variables: `HTTP_PROXY`, `HTTPS_PROXY` and `ALL_PROXY`. Most applications work this way, but a program that does not respect the variables is left unable to connect to the internet. Support for `proxychains` with `LD_PRELOAD`, which would intercept network calls at a lower level and make bypass more difficult, is listed as a future improvement.

*Filtering.* An allowed hostname is checked against denied resolved addresses before a direct dial, which stops it from being pointed at loopback, link-local, this host's own addresses or an IP in `deniedDomains`. When a connection exits through `parentProxy` or `mitmProxy`, the equivalent check depends on that hop. The README also warns that broad domains like `github.com` may allow data exfiltration and that domain fronting may bypass the filtering in some cases.

*Docker.* For Docker environments without privileged namespaces, `enableWeakerNestedSandbox` allows `srt` to work at the price of considerably weaker security. It belongs only where additional isolation is enforced by other means.

*Package location.* The package should sit outside all allowed write paths, in a global prefix outside them or invoked by `npx` from outside the project. If it sits in `<project>/node_modules/` and the project is writable, a sandboxed command can alter it, and the next `srt` run there executes the altered code unsandboxed. Copies compiled into an application do not have this problem.